**Field notes: distinct and call-type connector counts for Cowork**

The Claude Enterprise Analytics API reports connector activity in two places, user activity and connector usage. Several fields in both undercount Cowork cloud sessions, the sessions that run in Anthropic-managed environments instead of on a user's machine. Each entry below says when to distrust the value.

**`distinct_connectors_used_count`** (user activity, inside `cowork_metrics` and `chat_cowork_unified_metrics.sessions`). Most cloud-session connector use is missing for dates before December 14, 2026. A record showing connector calls beside a zero here is a known result of that gap.

**`distinct_user_count` and `unclassified_call_count`** (connector usage, per connector). These share the December 14, 2026 cutoff. The earlier dates aren't restated, so these two fields and the one above can jump that day while actual use stays flat.

**`read_call_count` and `write_call_count`** (connector usage). These can move the opposite way on December 14, falling because some calls are reported under `unclassified_call_count` instead. Totals from before and after that date shouldn't be compared for any of the five fields.

**`distinct_session_connector_used_count`** (connector usage, inside `cowork_metrics` and `chat_cowork_unified_metrics.sessions`). Many cloud sessions can be absent from this count whatever the date, so limiting a query to days after December 14 doesn't remove the gap.

**When later dates still look low.** For an organization that uses customer-managed encryption keys, `distinct_connectors_used_count`, `distinct_user_count` and `unclassified_call_count` can be low on any date. Some other data-handling restrictions have the same effect. An administrator who is unsure whether one applies can ask the organization's Anthropic account team.